**Can I seed the first characters of the reply on Claude Mythos Preview to force a format? I assumed only the numbered releases dropped that.**

No. That technique is called prefilling (starting the `Assistant` turn with your own text), and Claude Mythos Preview doesn't support it, just as Claude 4.6 and later models don't.

You have two alternatives on these models:

- **Structured outputs**, on models that support the feature. This is the choice for JSON that follows a schema, unless you need more flexibility than a schema allows.
- **System prompt instructions** that state the format you want.

When you write the instructions, define the format precisely with JSON, XML, or a custom template rather than describing it loosely.